# Checklist: using Claude on a Google Doc that came from outside

A vendor shares a proposal in Google Docs, and you want it tightened. This checklist is for Claude for Google Workspace, the sidebar extension for Docs, Sheets, and Slides that is in beta on Pro, Max, Ultra, Team, and Enterprise plans.

**Before approving anything**
- Remember that a file can carry instructions planted by its author, possibly in white text or a tiny font. This is called prompt injection.
- Look for labels on hidden text. Claude marks hidden text that it finds and treats what the document says as data, not as orders. It is designed not to share the file, fetch a link, or contact anyone because a document says to.
- Read each proposed action yourself anyway. Review matters most for files received from outside your organization.

**While the edit runs**
- Leave the sidebar and the document's tab open, since closing either one stops the work.
- Use other browser tabs freely in the meantime.

**Afterward**
- Expect collaborators to see Claude's changes in the document and in version history under your name. They cannot read your chat.
- Reverse the latest change with Undo. To go back further, open File, Version history, See version history and restore an earlier version. Both work because Claude's changes are normal edits in the file's history.
- Return to the same file in the same browser to pick the conversation up again. It is saved in the browser for that file, so you will not find it in a different browser, a private window, a copy made with File, Make a copy, or after clearing site data.